The commerce-builder plugin for Claude Code, in Anthropic's anthropics/commerce-agents repository, includes six skills: `commerce-architecture`, `commerce-prompt-caching`, `commerce-ui-tools`, `commerce-trust-safety`, `commerce-evals` and `commerce-merchant-operations`. Each holds rules for one area of building a shopping agent or a merchant agent on the repository's packages, and each loads when a conversation matches its description.